**No per-invocation runner for Rust MCP servers**

Authors used to npm, PyPI or NuGet may look for a Rust tool that plays the part of `npx`, `uvx` or `dnx` (the last one arrives with .NET 10 SDK Preview 6+). None exists for Cargo packages in the MCP Registry, which is currently in preview: installation is a one-time `cargo install`, and MCP clients then call the binary directly by name. For that reason, the registry's sample `server.json` metadata for a package with `"registryType": "cargo"` intentionally leaves out the `runtimeHint` property.